**What earns a ✓ in a connector check**

Trust breaks when a user is told an integration works and it does not. For that reason a ✓ requires a successful response to a simple MCP tool call, for example a list or search request sent to the connector. An entry in `.mcp.json` does not qualify, since it shows only that the connector is available, not that it is connected and responding. Claude follows this rule when checking integrations under the cold-start-interview skill, the setup interview of the corporate-legal plugin in Anthropic's anthropics/claude-for-legal repository.